**Hit `Ctrl+W` in Claude Code to trim a word and my whole `[Pasted text #1]` block vanished. Can I get it back?**

Press `Ctrl+Y` to paste the deletion back. Claude Code removes a `[Pasted text #N]` placeholder, the label that stands in for a long paste, as one piece whenever a deleted range reaches inside it. That happens with word or line shortcuts such as `Ctrl+W` and `Ctrl+K`, and with vim deletes that use an `f` or `t` motion, such as `df]`.

The restore key depends on how you deleted it: `Ctrl+Y` after a word or line shortcut, and `p` in NORMAL mode after a vim delete.